`contentMode` sets the tracing content mode for an Anthropic TypeScript SDK client that uses OpenTelemetry. Among the constructor options it sits two levels down: the `openTelemetry` option holds a `traces` object, and `contentMode` is a key of `traces`. Its full path is therefore `openTelemetry.traces.contentMode`. This client uses the value `"content"`:

```typescript
import Anthropic from "@anthropic-ai/sdk";

const client = new Anthropic({
  openTelemetry: { traces: { contentMode: "content" } },
});
```